`client.Organization.RateLimits.List` lists organization-level rate limits in the Anthropic Go SDK. It takes a context and an `anthropic.OrganizationRateLimitListParams` query, sends GET /v1/organizations/rate_limits, and returns `(*pagination.PageCursor[anthropic.OrganizationRateLimit], error)`. `List` is the only method on `client.Organization.RateLimits`. The workspace counterpart, `client.Organization.Workspaces.RateLimits`, has an `Update` method in addition to its own `List`.

```go
client.Organization.RateLimits.List(ctx context.Context, query anthropic.OrganizationRateLimitListParams) (*pagination.PageCursor[anthropic.OrganizationRateLimit], error)
```